# How to Retrieve the Claude Code Managed Settings Configuration with curl

These steps read a Claude Enterprise organization's Claude Code managed settings mode and its RBAC Group order from the Claude API. The Claude Code Managed Settings API is a beta limited to Claude Enterprise organizations.

**1. Prepare the credential.** Use an organization-level Admin API key that carries the `read:claude_code_managed_settings` scope, and store it in `ANTHROPIC_API_KEY`.

**2. Set the headers.** `anthropic-beta` is an array of beta values, and `ce-claude-code-managed-settings-2026-10-06` has to be among them on every call. If it is missing, or if the organization is not enabled for the beta, the response is `404`. `anthropic-version` is an optional string; the command below sends it anyway.

**3. Send the request.**

```bash
curl https://api.anthropic.com/v1/organizations/claude_code/managed_settings/configuration \
    -H 'anthropic-version: 2026-10-21' \
    -H 'anthropic-beta: ce-claude-code-managed-settings-2026-10-06' \
    -H "Authorization: Bearer $ANTHROPIC_API_KEY"
```

**4. Read the result.** A `200` response carries a `BetaClaudeCodeManagedSettingsConfiguration` object:

```json
{
  "mode": {
    "type": "organization"
  },
  "mode_updated_at": "2019-12-27T18:11:19.117Z",
  "rbac_group_order": [
    "rbac_group_012rppKaSVsmTo6NqRDXQXNF"
  ],
  "rbac_group_order_version": "rbac_group_order_version",
  "type": "claude_code_managed_settings_configuration"
}
```

The object has five fields. `type` never varies from `claude_code_managed_settings_configuration`. `mode` tells how the organization serves managed settings, and `mode_updated_at` tells when that last changed. `rbac_group_order` lists the IDs of the RBAC Groups that have settings, and `rbac_group_order_version` is the version of that list.